One customer order, one agent run: that is how a custom-furniture workshop uses Claude to produce cut lists and drawings. The order page should show the files from that order's run, and the developer's workaround is a prefix added to every filename and matched afterwards.

A run here is a Claude Managed Agents session, and the file listing can be limited to it directly. In the Anthropic Go SDK, `anthropic.BetaFileListParams` has a `ScopeID` field that takes the session ID wrapped in `anthropic.String`. The managed-agents beta goes into the `Betas` field of the same struct.

```go
files := client.Beta.Files.ListAutoPaging(ctx, anthropic.BetaFileListParams{
    ScopeID: anthropic.String(session.ID),
    Betas:   []anthropic.AnthropicBeta{anthropic.AnthropicBetaManagedAgents2026_04_01},
})
```

The result covers that one session, so the filename prefixes are no longer needed to tell orders apart.